Part 1 of the ai-governance-legal cold-start interview is titled "Builder, deployer, or both?" and is budgeted at 3-4 minutes. It opens by asking what the company does, on the reasoning that a SaaS vendor, a hardware distributor and a services firm have completely different playbooks. The user need not type a description. A link to the company website, its "about" page, its Wikipedia article or its latest 10-K will do, as will one sentence covering what is sold, to whom, and how: direct sales, channel, marketplace or subscription.